**Code review: fetching Plugins from a child organization**

The script under review calls Get Plugin in the Claude API's Plugins API, which is offered to Claude Enterprise organizations only (not Claude Platform organizations, nor those with HIPAA readiness enabled). Its key is an Admin API key with `read:org_audit`, created for all of the parent organization's linked organizations.

```bash
for PLUGIN_ID in $PLUGIN_IDS; do
  curl "https://api.anthropic.com/v1/organizations/plugins/$PLUGIN_ID?organization_id=engineering" \
      -H 'anthropic-version: 2026-10-21' \
      -H "Authorization: Bearer $ANTHROPIC_API_KEY" &
done
```

**Keep:** the URL path, the `anthropic-version: 2026-10-21` header and the `Authorization: Bearer` header all follow the standard form of the request. The key also suits the job, since `organization_id` lets a parent-wide `read:org_audit` or `read:compliance_org_data` key read a child organization instead of the one it was created in.

**Fix the parameter value.** `engineering` is neither a UUID nor an `org_`-prefixed ID, so these requests return a 400. Use one of those two forms.

**Expect 404s.** A well-formed ID still returns a 404 if that organization is not a child of the key's parent, or if the Plugins API is not available there.

**Pace the loop.** The trailing `&` launches every request at once. The limit is 300 requests per minute for the organization the key was created in (the parent, if the key has no organization of its own), and all Plugins API `GET` and validation requests share it.

```bash
for PLUGIN_ID in $PLUGIN_IDS; do
  curl "https://api.anthropic.com/v1/organizations/plugins/$PLUGIN_ID?organization_id=$CHILD_ORG_ID" \
      -H 'anthropic-version: 2026-10-21' \
      -H "Authorization: Bearer $ANTHROPIC_API_KEY"
  sleep 1
done
```

With a one-second pause, the loop sends at most 60 requests per minute.